A roadmap for a virtual pen pal app promises "instant lockout when Anthropic bans a user" for next month's release. The developer goes looking for a push notification to build it on.

Organization webhooks (beta on the Claude API, header `webhooks-2026-10-07`) define two event types about enforcement actions on user profiles. `user_profile.enforcement_action_opened` corresponds to Anthropic opening an action, meaning a restriction or a ban. `user_profile.enforcement_action_resolved` corresponds to that action ending.

Delivery of both isn't live: Anthropic doesn't send them. The developer may register an endpoint for the two types and write the handler against the event format, but no calls will reach it, so the release can't depend on them. What the app can read is the profile itself. `GET /v1/user_profiles/{id}` returns `enforcement_status` and `enforcement_actions`, provided the `anthropic-beta` header omits `user-profiles-2026-09-04` and earlier user profiles betas.